A repository can have a spend cap for Claude Code's PR Steward, and a session that reaches it stops watching its GitHub pull request. Putting the `claude-pr-steward-watching` label back on the pull request begins a fresh session, and doing what's left by hand is the other choice. The comment for this stop includes the words `this session's spend reached the repository's PR Steward budget`.